**Say a bad deploy leaves our Inference hooks signing secret blank or garbled. What should the verifier do then?**

It should refuse the request in both cases. For a garbled secret, decode strictly and catch the error, so your AI security server (the service that returns verdicts for a Claude Enterprise organization) rejects the request instead of crashing. A blank secret is dangerous in a different way: with an empty key, anyone could forge a signature, so test for it explicitly. Inside a Python verification function that returns `False` to reject:

```python
try:
    key = base64.b64decode(secret.removeprefix("whsec_"), validate=True)
except ValueError:
    return False  # misconfigured secret
if not key:
    return False  # empty key
```

The code strips the `whsec_` prefix and decodes the rest with the standard base64 alphabet.